An IT administrator looking after Windows workstations opens the permissions on a project folder while an agent is running and finds entries he did not add. He wants to know where they came from and whether they will stay.

They come from Anthropic Sandbox Runtime (srt), Anthropic's tool for restricting what a process can read and write. On Windows it enforces those restrictions by writing explicit ACEs (access control entries) for the `srt-sandbox` SID (security identifier) onto the paths in the configuration. The entries are additive and carry the `(OI)(CI)` flags. Paths listed in `allowRead` or `allowWrite` receive ALLOW entries, and paths listed in `denyRead` or `denyWrite` receive DENY entries. The administrator does not need to strip them out by hand after a normal run, because srt removes them at `reset()`.